A tester on a gardening-journal app is asked to confirm that new users can create an account while adding the app's connector in Claude. She has connected the test server as a custom connector and added `&idp_hint=claude` to the authorization URL, but she has no checklist for a pass.

For connector sign-up with Claude, part of the beta for signing in with Claude, a working flow looks like this after she signs in with the test Claude account:

1. Claude's approval page appears, and she approves the request.
2. The app's sign-up steps appear, if it has any.
3. The app's permission screen appears, where she allows Claude to access the account.
4. She returns to Claude with the connector connected.

Along the way, she checks that the app's privacy policy and terms appeared before the account was created. Once the run is complete, she removes the custom connector from Claude.